**Situating context**

A situating context, as used in the Claude Cookbook guide "Enhancing RAG with Contextual Retrieval" (September 13, 2024), is a brief Claude-generated description of what a chunk contains and where it fits in its document. In the guide's sample run, the Claude model set in its `MODEL_NAME` variable returned 76 output tokens for a code chunk. That description said the chunk holds the module documentation and initial struct definition for a differential fuzzing executor, and that it introduces the `DiffExecutor` struct, which wraps a primary and a secondary executor.